Teachers using a physics worksheet generator want to see how Claude reached each answer key. The developer reads `block.thinking` from the response's thinking blocks on Claude Opus 5.6 and finds empty strings, then starts drafting a prompt that asks Claude to restate its steps in the answer.

That workaround is unnecessary. In the Claude API, thinking text is an opt-in. On Fable 5/5.1/5.2, Mythos 5/5.1/5.2, Opus 4.7+ and Sonnet 5+, the display defaults to omitted, which leaves the thinking text empty. Setting `display: "summarized"` inside the `thinking` object returns it. With the TypeScript SDK:

```typescript
const response = await client.messages.create({
  model: "claude-opus-5-6",
  max_tokens: 16000,
  thinking: { type: "adaptive", display: "summarized" },
  messages: [{ role: "user", content: "A cart covers 12 m in 4 s. Find its speed." }],
});
```

Blocks whose `type` is `"thinking"` then carry text in `block.thinking`.